Nobody at the furniture retailer remembers the install date. The agents that write product descriptions have been running on Kubernetes for a while, and a developer is digging through old chat messages to estimate when their credential lapses.

The cluster can answer directly. In a self-hosted Claude Managed Agents install, the Helm charts create an environment key and store it in a Kubernetes Secret. To see when that key expires, describe the Secret `cma-environment` in the sandboxes' namespace, `cma`:

```bash
kubectl -n cma describe secret cma-environment
```

An environment key is valid for 365 days, and it must be renewed before it expires. The date matters for planning, because the server chart's `helm upgrade` command stores a new key only if the current key expires within 60 days. This command covers the key that the charts created.